At a manufacturer of farm equipment, a data engineer named Tomas has thousands of pages of repair manuals and wants Claude to answer mechanics' questions from them. For now he copies the passages he thinks are relevant into each prompt himself. The Claude Academy course "Building with the Claude API" has a module for this kind of problem, "RAG and Agentic Search", where RAG means Retrieval Augmented Generation. Its seven lessons are Introducing Retrieval Augmented Generation, Text chunking strategies, Text embeddings, The full RAG flow, Implementing the RAG flow, BM25 lexical search and A Multi-Index RAG pipeline. Text chunking strategies relates to dividing his manuals into pieces, and Implementing the RAG flow is the lesson on building it. Tomas will find the module between Tool use with Claude and Features of Claude.